**What "mannered prose" means in a Claude Fable 5.1 prompt**

*Someone on my team said to ban "mannered prose." Never heard the term. What would I actually tell Claude Fable 5.1?*

Mannered prose trades plain statement for metaphor and flourish. A mannered writer turns "this point still matters" into "this point earns its keep," or "a parameter worth varying" into "a dial worth turning." The full instruction for Claude Fable 5.1 spells out two costs: readers must work harder so that the writer can perform, and metaphors carry in connotations that the writer never chose. It closes by telling the model to say what it means and to use a literal phrase whenever one is available. If you want something shorter, this single line also tends to work:

```text
Please remove all mannered prose.
```